**Embedding Zoom Virtual Agent in an Android app: the integration model**

Anthropic's knowledge-work-plugins repository on GitHub includes a partner-built Zoom plugin, a Claude plugin for planning, building and debugging Zoom integrations. One of its skills, `virtual-agent/android`, deals with integrating Zoom Virtual Agent on Android via WebView, the Android component that displays web content inside an app. The skill is meant for four kinds of work: Java/Kotlin bridge callbacks, native URL handling, `support_handoff` relay, and lifecycle-safe embedding.

The skill describes the integration in four parts. First, the app hosts the campaign URL in an Android WebView. Second, it injects runtime context into that page through `window.zoomCampaignSdkConfig`.

The third part connects the web side to the native side. The app registers a JavaScript bridge, the link through which script in the page reaches the app's Java or Kotlin code, and the bridge covers three names: `exitHandler`, `commonHandler` and `support_handoff`. A hard guardrail in the skill governs the order here, stating "Initialize handlers before expecting JS callbacks."

URL policy is the fourth part. The skill has the app apply it via `shouldOverrideUrlLoading`, together with multi-window callbacks that it marks as optional.

These parts line up with the skill's stated purpose. Bridge callbacks and the `support_handoff` relay belong to the JavaScript bridge, while native URL handling belongs to the URL policy. For Zoom's own material, the skill points to the official docs at https://developers.zoom.us/docs/virtual-agent/android/.